**Out-of-range indexing in Python and JavaScript**

Python raises IndexError on an out-of-range index, while JavaScript quietly yields `undefined`. The rulebook used to migrate toml 0.10.2 to TypeScript had no rule for this mismatch. As a result, for `_dump_str('\x01')`, where Python throws, the rulebook port (Translation A) read a missing `parts[1]` and produced `"01xundefined"`, which the compiler tsc did not flag. The scratch port (Translation B) gave valid output, a deliberate departure from the Python parity baseline. Neither was accepted: the run1-toml difference report in Anthropic's `code-migration-kit-with-claude-code` repository called the case "both wrong" and assigned the gap to Amendment 2.